**Pre-launch checklist: a sensitivity label column in a Claude Enterprise file report**

Use this list before adding a "classification" column to a report built on the Compliance API. The column reads `purview_sensitivity_labels`, the field that reports Microsoft Purview Information Protection sensitivity labels (MIP labels, such as Confidential) as they stood when a file was uploaded. Label reporting is in beta for Claude Enterprise organizations.

1. **Confirm that your organization receives labels.** Some don't, including those with zero data retention or on a HIPAA-ready Enterprise plan.
2. **Skip any enablement ticket.** The feature has no switch, and Microsoft Purview needs no configuration, since Anthropic takes the labels from the file itself.
3. **State the covered formats on the report.** They are Word, Excel, PowerPoint, and PDF files that members upload to a chat or project.
4. **List the known blind spots.** Some content arrives at Claude only as text and has no labels in file metadata, chat messages, or the Activity Feed. Text from Claude connectors is one example. Word and PowerPoint files are another, either in a project on claude.ai or in a chat with code execution off.
5. **Render a missing or `null` field as "no answer recorded", never as "unlabeled".** The upload may predate labels, the file may have been added in a way that records nothing, or the organization may not get labels. Such a file can still carry a label.
6. **Add a caveat about trust.** A person with edit access to the file can alter or strip the label values before uploading it.
7. **Keep enforcement out of scope.** The report describes uploads that already happened. Allowing or denying an upload by its label is the job of label checks in Inference hooks.